The choice of programming language affects how code streams a Claude Messages API response through an Anthropic SDK. A project that wants both synchronous and asynchronous streams can get them from the Python SDK. TypeScript developers, like Python developers, have multiple streaming approaches to pick from in their SDK. For PHP, the SDK's streaming entry point is `createStream()`.